**I embroider names on baby blankets, and buyers sometimes leave the name off or type far too much. Can Claude catch that in my Etsy orders before I start stitching?**

The Order Management for Etsy plugin in the Claude marketplace has a skill for this, called `check-personalization`. It checks the personalization text in your open Etsy orders before the items are made, and it finds what is missing, unclear or too long. A blank name field and an overlong message are both the kind of problem it looks for. Embroidery is one of the cases the skill is meant for, along with sellers who engrave or print names.